Teaching Claude Code a particular workflow, such as following a deploy runbook, scaffolding a component or producing a PDF report, is done by packaging instructions together with helper files. The package can be called with a leading `/` like a built-in command, or it can load by itself when relevant to the task. This package is a skill, and `/skills` shows which ones your session has.